**Q: I keep seeing Meeting.ai mentioned next to Claude. What is it, and what would I use it for?**

Meeting.ai is a plugin listed in the Claude marketplace, and its purpose is meeting notes. The listing sums it up in one line: "Record, read, and share your meeting notes with Claude." Those three verbs cover the job. With the plugin, a user can have a meeting recorded, read the notes from it, and share those notes, all while working with Claude. The marketplace page for Meeting.ai has an "Add to Claude" link, which opens in a new tab.